**The `resources` array for multiple GitHub repositories (Claude Managed Agents, beta)**

The `resources` array, passed when creating a Claude Managed Agents session, determines which GitHub repositories are mounted in the session sandbox. C# and Go SDK users write the field as `Resources`. Each repository gets its own entry with `type` set to `"github_repository"`, so two repositories need two entries. An entry holds that repository's `url`, its `mount_path` (the directory under `/workspace` to clone into) and its `authorization_token` (the GitHub token used for cloning and pushing).